`BetaComplianceReviewNoticeKind` is the type in Anthropic's beta Compliance API that gives the kind of a review notice. It is one of four types:

```
BetaComplianceReviewNoticeKindResponseRequested
BetaComplianceReviewNoticeKindWarning
BetaComplianceReviewNoticeKindQuestion
BetaComplianceReviewNoticeKindActionTaken
```

That set can grow. Anthropic's API documentation says that new types can appear, and it tells callers to accept a type that they don't know.